A regional theater's `box-office` namespace has a working connection to Claude for answering seating questions. Now the `programs` namespace, on the same OpenShift cluster, needs Claude to draft cast biographies, and the quickest edit seems to be loosening the existing rule until both fit.

Workload Identity Federation (WIF) calls for the opposite. A federation rule maps matching Kubernetes service account tokens to an Anthropic service account, and each namespace should get a rule of its own and an Anthropic service account of its own. The `box-office` rule stays untouched. For `programs`, create a new Anthropic service account and a new rule targeting it, with `subject_prefix` set to `system:serviceaccount:programs:bio-writer` and `audience` set to `https://api.anthropic.com`. Put the new `fdrl_...` ID in the pod's `ANTHROPIC_FEDERATION_RULE_ID` and the new `svac_...` ID in `ANTHROPIC_SERVICE_ACCOUNT_ID`.

Widening can go badly: `system:serviceaccount:*` matches every service account in the cluster.